The `useFargateSpot` option of the CDK stack in the archived repository anthropics/riv2025-long-horizon-coding-agent-demo switches the deployment to Fargate Spot instances, which the infrastructure README describes as 60% cheaper. The README's cost-optimized example turns it on and also reduces CPU, memory and log retention. Its production example raises CPU and memory instead.

```bash
# Cost-optimized deployment
cdk deploy \
  -c useFargateSpot=true \
  -c cpu=1024 \
  -c memory=4096 \
  -c logRetentionDays=3

# Production deployment with more resources
cdk deploy \
  -c projectName=claude-code \
  -c environment=prod \
  -c cpu=4096 \
  -c memory=16384
```